A review queue at a media company opens a ticket for any Claude plugin marked as failing its safety check and treats everything else as clean. Plugins with no verdict slip through.

In the Plugins API for Claude Enterprise organizations, `content_scan.assessment` is set only when `content_scan.status` is `completed`, and is `null` otherwise. It has four values:

- `pass`: nothing was found.
- `warn`: something was found that does not block use, or a failed scan was allowed in claude.ai.
- `fail`: something was found that blocks use.
- `unknown`: there is no verdict.

`reason` gives the main concern for `warn` or `fail`, and is `null` if the scan reported none. When `status` is `errored`, `reason` explains why there is no assessment. In other cases it is `null`. The queue should ticket `warn`, `fail`, `unknown`, and `errored` results.